A backend engineer named Tomás launches Claude Code in `packages/api/` and notices that the written procedures his colleagues keep in `packages/shared/` never come up, even when his change touches a shared type.

Those procedures are skills, on-demand instructions stored under `.claude/skills/`, and which ones are in scope depends on where Claude Code starts. From a subdirectory such as `packages/api/`, the session sees skills from that directory, from every parent up to the repository root, and from the user and enterprise levels. A sibling package is not a parent, so its skills stay out.

To bring them in, Tomás adds the sibling at launch:

```bash
claude --add-dir ../shared
```

The `--add-dir` flag lets Claude read and edit files in that directory and loads its skills too. The `additionalDirectories` setting loads skills only when it is set in `.claude/settings.local.json`, in v2.1.349 or later.